**Q: Our intake says this letter won't have settlement protection in the forum. So /demand-draft keeps compromise offers out entirely, and a "without prejudice" label wouldn't fix things, yes?**

Yes on both points. Under the /demand-draft skill in Anthropic's claude-for-legal repository, when the intake flags the communication as not carrying settlement-communication protection in the forum, the draft includes no offer to compromise, no "without prejudice" framing, and no language that could be characterized as a settlement communication. The skill's rule is headed "No settlement discussion on the record unless intended." On the label, the skill's position is that protection attaches from conduct and context, so labeling alone is not a cure.